**Roughly 80 tools, tool search enabled on the Claude API. Which ones should stay loaded up front?**

Two groups. The first is the tool search tool itself (`tool_search_tool_regex_20251119` or `tool_search_tool_bm25_20251119`): never set `defer_loading: true` on it. At least one tool in the request has to remain non-deferred, and normally that is the search tool.

The second group is your 3–5 most frequently used tools. Leave `defer_loading` off them so they enter the context immediately and Claude can call them without searching first. The remaining tools can carry `defer_loading: true` and will load when a search finds them, though their full definitions still go in the `tools` array. Tool search is supported on Claude 4.5 and later models.